The QuickBooks in Claude plugin includes help for people who have never used QuickBooks. It can walk a newcomer through creating an account in minutes. After that, it helps connect bank accounts and cards and bring in sales from systems like Shopify, PayPal, Stripe, and Square.